`GET /v1/compliance/apps/code/artifacts` is the List Code Artifacts endpoint of the Claude Compliance API. It returns the Artifacts owned by organizations that sit under the parent organization. The results arrive in a `data` array, one page at a time, ordered by Artifact identifier (the `id` field) rather than by when each Artifact was created.

```bash
curl https://api.anthropic.com/v1/compliance/apps/code/artifacts \
    -H 'anthropic-version: 2026-10-21' \
    -H "Authorization: Bearer $ANTHROPIC_COMPLIANCE_API_KEY"
```